**Seeing the raw event sequence of a Claude API stream**

*For debugging, I want to watch the events themselves go by, with no helper layer on top. Does the Anthropic Python SDK have a lower-level mode?*

It does. Pass `stream=True` to `client.messages.create()`, and the call returns a raw event iterator that you loop over directly:

```python
for event in client.messages.create(
    model="claude-opus-5-6",
    max_tokens=64000,
    messages=[{"role": "user", "content": "Write a story"}],
    stream=True,
):
    print(event.type)
```

This prints the type of every event as it arrives. Be aware that this form does no final-message accumulation for you: nothing assembles the complete message as the events pass. If you need that, use the recommended helper, `client.messages.stream()`, which accumulates state and offers `get_final_message()`.